**Q: I'm new to running Claude Code unattended. Are there interactive or connector things that won't get approved automatically whatever mode I choose?**

There are. No permission mode, including `bypassPermissions`, auto-approves these:

- Tools that require user interaction, meaning the built-in `AskUserQuestion` tool and MCP tools marked `requiresUserInteraction`
- The first file transfer from your computer to each supporting connector other than Google Drive, Gmail, and Microsoft 365
- The cross-session messaging safeguards
- Subscriptions to MCP events

These four belong to a longer set of actions that Claude Code keeps out of every mode's automatic approval. A `PermissionRequest` hook or a mod can approve some of the actions in that set, but choosing a more permissive mode does not.